**Q: During an alts brief in Claude for Financial Advisors, `ListConnectors` came back empty. My understanding is that this doesn't prove our platforms are disconnected. Do I have that right?**

A: Yes. According to the alts-brief skill, `ListConnectors` can answer "No installed connectors found" even in a session with several live, working connectors. In some clients it renders a user-facing card instead of returning data at all. For those reasons the skill treats an empty result as "unknown", never as "nothing is connected". In the skill's words, the tool "explains a gap, it never establishes one". Whether a platform such as iCapital, Addepar or CAIS is connected is determined by what the read sent to that platform returns.